To check from Claude how a testing campaign is doing, a team can pull a campaign report with `fetch_campaign_report_tool` or a day-wise data report with `fetch_campaign_daywise_data_report_tool`. An overview of campaigns comes from `get_campaigns_overview_tool`, a variation's code from `get_campaign_variation_code_tool`, and account details from `get_account_details_tool`. These five reporting and lookup tools are part of the Wingify plugin listed in the Claude marketplace.